# Headers of the Create a Message Batch endpoint

`anthropic-version`, `anthropic-user-profile-id` and `anthropic-workspace-id` are the three headers listed for Create a Message Batch (`POST /v1/messages/batches`) in the Claude Message Batches API. Each one takes a string value, and each is optional. Of the three, `anthropic-user-profile-id` supplies the user profile ID to which the requests in the batch are attributed.

```
anthropic-version
anthropic-user-profile-id
anthropic-workspace-id
```